Provisioning work in Zoom Phone spans numbers and hardware. An app can list, update and assign phone numbers, add BYOC and peering numbers, and list BYOC SIP trunks and ported numbers. On the hardware side it can update or delete a device, reboot a desk phone, list firmware update rules, generate activation codes for common areas, and add a Zoom Room to Zoom Phone. The partner-built Zoom plugin for Claude places these APIs under `phone:master`, the classic OAuth scope for sub accounts' Zoom Phone information.